Sam, a graduate student, wants a clean slate on Claude Academy after months of half-started courses. He still uses Claude daily for his thesis and assumes that closing his whole Claude account is the only way to erase the record.

Academy data can be deleted separately. Sam clicks his avatar in the top right, chooses **Settings**, then **Delete your Academy data**. His Claude account stays.

The action is permanent. It removes his enrollments, progress, activity, quiz attempts, and completion badges, and any badge links he has shared stop working, including one he put on his CV. It changes nothing on Skilljar, Anthropic's old course site, so the history he has there remains as it was.